Zoom User Authorization OAuth starts when the user clicks "Add App". As the OAuth guide of the partner-built Zoom plugin for Claude diagrams it, the app then redirects the browser to `https://zoom.us/oauth/authorize` with these parameters:

```
client_id={ID}
redirect_uri={URI}
response_type=code
state={RANDOM}
```

The user sees an "Allow" page. After the user clicks "Allow", Zoom redirects the browser to the app's callback:

```
{REDIRECT_URI}?code={CODE}&state={STATE}
```